A game studio's agent starts lengthy asset builds on an MCP server. One call closes with an error result, yet the build later finishes on the studio's machines.

The build was an MCP Task, a long call in a Claude Managed Agents session with async tools (beta, header `managed-agents-2026-04-01`). Anthropic's server checks the task's status until it ends, but in some cases it closes the call with an error result instead. The work might still complete on the MCP server.

The MCP server gets a cancel request when:

- Anthropic's server ends the script, such as at an interrupt.
- The task asks for input, which a session can't give.

It gets none when the call reaches its 24-hour time limit, when the MCP server rejects a status check, or when status checks keep failing. Before relaunching, the studio should check whether the build completed.